**Tests first, tracked in a file Claude can read**

An engineer is using Claude to rebuild a warehouse inventory service over many sessions. His workaround is a paragraph pasted into each new session describing which parts seem to work. The paragraph drifts out of date, and nobody is sure what still fails.

For a task spanning multiple context windows (the span of conversation Claude holds at once), Anthropic's guidance for current Claude models is to ask Claude to create tests before starting the work. Claude should also track them in a structured format such as `tests.json`. The benefit is a better long-term ability to iterate.

His opening prompt could say:

```text
Before starting on the inventory service, create tests for it.
Keep track of them in a structured format in tests.json.
```

Later sessions then read test status from that file, replacing his hand-written summary.